**Q: I just set up OpenTelemetry export with the Anthropic Terraform provider. How can I tell whether spans are reaching my endpoint? The health fields I see are all empty.**

Look at `delivery_health.traces`, a read-only block on `anthropic_telemetry_destination` that reports the most recent results of span deliveries. It has three fields. `last_success_at` is the time of the latest successful delivery, `last_error` is a message describing the latest failed one, and `last_error_at` is the time of that failure.

Each field stays null until its event happens. `last_error` and `last_error_at` remain null until a delivery first fails, and `last_success_at` remains null until a delivery first succeeds. All three being null means that no delivery has succeeded or failed yet.